Comparing models and understanding a real user's experience call for different timing numbers, and collapsing them into one loses the ability to tell which is which. Model comparison uses clean time-to-first-token (TTFT), time-to-last-token (TTLT) and output-tokens-per-second (OTPS). The user's view is total wall-clock time with retries and backoff included, which should be stored in its own per-trial field next to the attempt count and the reason each failed attempt failed. Claude looks for this separation when it audits an eval with the eval-audit-and-sweep skill, whose checklist is `audit.md` in the anthropics/cwc-workshops repository.